Rolling Claude Code out to a whole team on Google Cloud's Agent Platform, the service formerly called Vertex AI, calls for two things: configuring it through environment variables and pinning model versions ahead of the rollout. The environment-variable route, known as manual setup, also fits CI and scripted enterprise deployments. An individual who holds Google Cloud credentials and simply wants to begin working can skip that route and use the other option, the login wizard built into Claude Code.